Marisol runs a small bakery and has just paid her six staff. She wants the pay to show up in her accounting records and asks Claude whether it can put it there for her.

The Books Sync reference of the payroll-prep skill, part of Anthropic's small-business plugin in the GitHub repository anthropics/knowledge-work-plugins, covers posting payroll to the ledger after it runs. There are two routes. If the connector to her ledger has a journal-write path, meaning it can create journal entries, Claude posts through it. If not, Claude hands Marisol or her bookkeeper a balanced entry to key in.

Which ledgers can take the post through their connector is a capability that changes by release. So the skill tells Claude to check before promising Marisol a direct post, and never to name one ledger as the expected home for the entry.